Ben spent an afternoon telling a study tool about his classes, his bar state and how he likes to learn. An update is now available, and he worries that installing it will erase all of that.

The tool is the law-student plugin from Anthropic's claude-for-legal repository, and Ben's details are kept in his practice profile, a file stored here:

```
~/.claude/plugins/config/claude-for-legal/law-student/CLAUDE.md
```

The profile at that path survives plugin updates, so Ben does not need to repeat the setup interview (`/law-student:cold-start-interview`) because of an update. Everything else the plugin stores lives in his working directory, including flashcard decks, IRAC session feedback, writing feedback and exam forecasts. If Ben wants to find his settings, he looks at the config path above. For his study files, he looks in the working directory.